Whenever Noor, a backend developer, clicks the Anthropic tile in her company's login dashboard, she lands on claude.ai. She wanted Claude Console, and her company's Console organization shares single sign-on (SSO) settings with its Enterprise plan organization.

Starting from the dashboard tile is IdP-initiated login, meaning that sign-in begins at the Identity Provider (IdP). It isn't currently supported for Console organizations that share SSO settings with a Team or Enterprise plan organization, and users who try it are redirected to claude.ai.

There is a workaround if the IdP allows it. Her administrator can create a bookmark in the IdP called "Claude Console" that links to:

```
platform.claude.com/login?sso=true
```

Clicking that bookmark redirects Noor to Console for SP-initiated login, where sign-in starts from Console itself instead of the IdP.